When Rust code moves a models, messages or message batches call to the beta resources of the Anthropic Rust SDK, the endpoint path stays the same and so does the name of the params type. What changes is the type that comes back. Counting tokens still hits `POST /v1/messages/count_tokens` with `MessageCountTokensParams`, but the result becomes `BetaMessageTokensCount` rather than `MessageTokensCount`. These `Beta`-prefixed results come from the resources under `client.beta()`, which parallel `client.models()`, `client.messages()` and `client.messages().batches()`.

```rust
// params is a MessageCountTokensParams
client.messages().count_tokens(params).await        // MessageTokensCount
client.beta().messages().count_tokens(params).await // BetaMessageTokensCount
```